**`ANT_VERSION` and `TARGETARCH` in the sandbox Dockerfile**

`ANT_VERSION` and `TARGETARCH` are the two build arguments in Anthropic's example Dockerfile for a Claude Managed Agents (beta) spawn-script sandbox. `ANT_VERSION` is set to `2.24.0` and picks the `ant` CLI release. `TARGETARCH` decides `ARCH`: the value `arm64` yields `arm64`, and any other value yields `amd64`. Both results go into the download URL, and `tar` unpacks the `ant` binary into `/usr/local/bin`.

```dockerfile
ARG ANT_VERSION=2.24.0
ARG TARGETARCH
RUN ARCH=$([ "$TARGETARCH" = "arm64" ] && echo arm64 || echo amd64) && \
    curl -fsSL "https://github.com/anthropics/anthropic-cli/releases/download/v${ANT_VERSION}/ant_${ANT_VERSION}_linux_${ARCH}.tar.gz" \
    | tar -xz -C /usr/local/bin ant
```